List Agent Versions, a beta Managed Agents endpoint of the Claude API, can be called with curl at `api.anthropic.com`. The command puts the agent's ID in the path, sends the version and beta headers, and authenticates with an API key as a bearer token:

```bash
curl https://api.anthropic.com/v1/agents/$AGENT_ID/versions \
    -H 'anthropic-version: 2026-10-21' \
    -H 'anthropic-beta: managed-agents-2026-04-01' \
    -H "Authorization: Bearer $ANTHROPIC_API_KEY"
```

The shell variables `AGENT_ID` and `ANTHROPIC_API_KEY` supply the agent ID and the key.